Summary first, signature second, answer third: that is the sequence a direct HTTP integration sees when the Claude Messages API streams a response that includes summarized thinking. In a `claude-opus-5-6` example, `content_block_start` at index 0 supplies `{"type": "thinking", "thinking": "", "signature": ""}`. The summary fills in through `thinking_delta`, a `signature_delta` follows, and `content_block_stop` ends the block. Index 1 then holds the `text` block, and `message_delta` reports `end_turn`. Everything at index 0 makes up the `thinking` block.